A platform engineer at a logistics firm got a ticket from a developer whose coding session sat idle for five minutes, waiting for a click, and then ended the turn. The firm ran Claude Desktop as a third-party (3P) deployment over a Gateway connection and had just updated.

The cause was a breaking change in Claude Desktop v6.28899.2 (2026-11-19). Auto mode, the default mode in Code, relies on a safety check, and on Gateway connections that release had the gateway's provider run the check. If no result came back, Code waited five minutes for someone to pick Continue and then ended the turn.

The engineer had two options. One was to check the gateway, since the result had to come back through it. The other was to set `inferenceGatewayAutoModeServerChecks` to `false`.